Last time, a stray press of Enter left a florist marketplace's developer with a blank credentials file. Now she has to save a replacement secret for the server that lets Claude reach the order tools, and she wants neither a blank file nor the value on screen.

For a Claude Enterprise MCP tunnel on Docker Compose, the connect token (the credential a host connects with) belongs in `data/connect-token`. This command, run from the deployment directory, uses a subshell, prompts without echoing, and writes the file only when the token isn't empty:

```bash
(
  sudo -v && printf 'Connect token: ' && read -rs TOKEN; echo
  [ -n "$TOKEN" ] && printf %s "$TOKEN" |
    sudo install -m 0400 -o 65532 -g 65532 /dev/stdin data/connect-token &&
    sudo ls -l data/connect-token
)
```

In the listing that it ends with, she should see the current time and a size above zero. Recreating the `tunnel-client` service comes next.